**`IZoomSDKRendererDelegate`**

`IZoomSDKRendererDelegate` is the base class for a raw video delegate in the Zoom Meeting SDK for Windows. The zoom-meeting-sdk-windows skill of the Zoom plugin defines a subclass named `ZoomSDKRendererDelegate` with three overrides. `onRawDataFrameReceived(YUVRawDataI420* data)` is where video frames arrive. The example's `onRawDataStatusChanged(RawDataStatus status)` prints the new status, and its `onRendererBeDestroyed()` prints a message when the renderer is destroyed.

```cpp
class ZoomSDKRendererDelegate : public IZoomSDKRendererDelegate {
public:
    void onRawDataFrameReceived(YUVRawDataI420* data) override {
        if (!data) return;
        // handle the frame
    }
    void onRawDataStatusChanged(RawDataStatus status) override {
        std::cout << "Raw data status: " << status << std::endl;
    }
    void onRendererBeDestroyed() override {
        std::cout << "Renderer destroyed" << std::endl;
    }
};
```